After `The server has refused to renew this session's access to the model` appears in a Claude Code self-hosted session, you don't have to wait for a new token: start a new session. The message follows HTTP 400 answers to the runner's token requests, so if the new session also fails, check whether a proxy or gateway of yours sent that 400. If none did, contact your Anthropic account team and give them the first session's ID. Self-hosted environments are in public beta on Team and Enterprise plans.